**Building `ptc_tools` for Programmatic Tool Calling in Python**

`ptc_tools` is the tool list that the Claude Cookbook tutorial on Programmatic Tool Calling (PTC), published November 24, 2025, sends to the beta messages API of the Claude API. It is built in three steps from an existing list named `tools`: a deep copy, an `allowed_callers` setting that makes each tool callable from code execution, and the addition of the code execution tool itself. Only tools that are safe for programmatic or repeated execution belong in such a list.

```python
import copy

ptc_tools = copy.deepcopy(tools)
for tool in ptc_tools:
    tool["allowed_callers"] = ["code_execution_20250825"]

ptc_tools.append(
    {
        "type": "code_execution_20250825",
        "name": "code_execution",
    }
)
```